Classification consistency and edge case handling are success criteria for a Claude ticket router that each rely on a dedicated set of test inputs. For classification consistency, a set of standardized inputs is run periodically to confirm that similar tickets are classified the same way over time, and the target is a rate of 95 percent or higher. For edge case handling, the test set holds unusual or complex tickets, and the target is routing accuracy of at least 80 percent.